**Q: Field mapping in the Claude for Manufacturing custom-connector skill: what's in each row?**

Every row keeps its evidence. It holds the source field, that field's original value and unit, the proposed destination, the transform it needs, its status, the owner role who confirms it, and the open question. Status follows a fixed rule. A row is *proposed* until evidence from the customer's own instance exists, and it becomes *confirmed* only after Step 10, the test against real data. A field with no honest destination is listed as unmapped, together with the reason.